Dana runs IT for a small architecture firm that has just started tagging @Claude in Slack. She opens the admin settings, sees several kinds of objects, and wants a single reference explaining what each one is and how they relate.

The `config-guide` skill is that reference. It ships in the `claude-tag-troubleshoot` plugin, a Claude Code plugin in the GitHub repository `anthropics/claude-tag-plugins`. @Claude is the agent that responds when tagged in a connected chat surface, and this skill is a guide to configuring it.

Its subjects are agents, agent scopes, identity profiles, presets, connections, rules, GitHub repositories and custom instructions. Beyond defining those objects, it explains the inheritance model, meaning how settings pass from organization to workspace to channel, and it sets out configuration best practices. Dana's questions about any of these topics fall within its coverage.